pdftotext is a command-line tool from poppler-utils that writes the text of a PDF to a text file. Anthropic's pdf skill, in the GitHub repository anthropics/skills, shows three ways of running it: plainly, with `-layout` to preserve the layout, and with `-f 1 -l 5` to limit extraction to pages 1-5.

```bash
# Extract text
pdftotext input.pdf output.txt

# Extract text preserving layout
pdftotext -layout input.pdf output.txt

# Extract specific pages
pdftotext -f 1 -l 5 input.pdf output.txt  # Pages 1-5
```